# A pairing session: permissions for a pipeline that sets up Claude Platform on AWS workspaces

Two engineers are preparing the AWS IAM role for their CI/CD pipeline. Claude Platform on AWS names its IAM actions with the prefix `aws-external-anthropic`.

**Ines:** The pipeline has to create workspaces and maintain them. It should never be able to run inference. What goes on the role?

**Tomas:** One Allow statement with five workspace actions:

```json
{
  "Version": "2012-10-17",
  "Statement": [
    {
      "Effect": "Allow",
      "Action": [
        "aws-external-anthropic:CreateWorkspace",
        "aws-external-anthropic:GetWorkspace",
        "aws-external-anthropic:ListWorkspaces",
        "aws-external-anthropic:UpdateWorkspace",
        "aws-external-anthropic:ArchiveWorkspace"
      ],
      "Resource": "*"
    }
  ]
}
```

That covers creating, reading, listing, updating and archiving. `CreateInference` and `CreateBatchInference` aren't there, and the policy holds no inference permission of any kind.

**Ines:** The asterisk bothers me. I would have put a workspace ARN in `Resource`.

**Tomas:** It wouldn't work for two of the five. `CreateWorkspace` and `ListWorkspaces` operate at the level of the account, not of a workspace. Specifying a workspace ARN on those actions has no effect, so the policy uses `"Resource": "*"`.

**Ines:** Suppose someone needs to archive a workspace by hand while the pipeline is down. Do they have to call the Admin API themselves?

**Tomas:** No. The Admin API is one option of three. Creating, updating and archiving are also possible in the AWS Console. The Claude Console supports the same three operations, but only for a user with the Admin role.